Three products share one backend at a farm-supply co-op: a pesticide label explainer, an equipment help line and an ordering assistant. Each is pinned to a Claude Opus or Claude Sonnet version. The backend owner wants to know which ones can have the API hand off declined requests.

The feature is server-side fallback, in beta on the Messages API, and support depends on the model version. Among Opus models, the list holds Claude Opus 5.6 (`claude-opus-5-6`), Claude Opus 5.5 (`claude-opus-5-5`) and Claude Opus 5 (`claude-opus-5`). Among Sonnet models, it holds Claude Sonnet 5.6 (`claude-sonnet-5-6`) and Claude Sonnet 5.5 (`claude-sonnet-5-5`).

A product on one of those five can add the `fallbacks` field and the `server-side-fallback-2026-07-01` beta, on the Claude API or Claude Models on Google Cloud (Anthropic managed). A product whose model isn't listed uses client-side fallback, in which the SDK retries.